**One stray key fails a Claude Tag plugin request**

Adding a second key to the body of a Bundle plugin update earns a `400` response. The Claude Tag API, in beta and limited to Claude Enterprise organizations, rejects a body such as this one:

```json
{"plugin_ids": [], "instructions": ""}
```

Instructions belong to a different request, Update Bundle. The plugin request, Update Bundle Plugins, takes a single field called `plugin_ids`. When you work through an SDK, match the capitalization to the language: Go uses `PluginIDs`, PHP uses `pluginIDs`, C# uses `PluginIds`, and Java uses `pluginIds`.